**How to write a regression test for append-only history on Claude Fable 5.2**

Claude Fable 5.2 and Claude Mythos 5.2 return a 400 error, `The block is bound to a different conversation`, when a Claude API request fails the prefix check. That check asks whether the `system` prompt, the `tools` or any earlier message ahead of a thinking block (the model's reasoning) changed after the model produced the block. The error is a breaking change from Claude Fable 5.1, so code that builds its own requests deserves a test.

**Step 1.** Record the request bodies of consecutive turns and compare them in Python:

```python
def assert_prefix_intact(previous, current):
    assert current.get("system") == previous.get("system")
    assert current.get("tools") == previous.get("tools")
    n = len(previous["messages"])
    assert current["messages"][:n] == previous["messages"]
```

The last line fails if an earlier message was changed, reordered or removed.

**Step 2.** Assert separately that each assistant turn goes back exactly as the API returned it, with every block present and in the same order.

**Step 3.** Exercise any trimming logic, since deleting old messages is an edit. Compare its threshold with current limits: both models have a 1M token context window, as default and maximum, and 128k max output tokens.

**Step 4.** If a failing path has to stay live during the repair, send the `thinking-binding-controls-2026-08-01` beta header and include this setting in the request body:

```json
{"thinking": {"block_binding": {"prefix_mismatch_behavior": "drop_block"}}}
```

The API then drops the affected thinking blocks and continues without the 400 error. Keep the test failing until the edit itself is fixed, because `"drop_block"` is a stopgap and dropping blocks can raise output tokens.